# Design note: the read-only state on a spend limit

A tool that displays or edits spend limits should not treat `amount` as the whole story. Objects from the Claude API's beta List Spend Limits endpoint (`GET /v1/organizations/spend_limits`) carry two read-only fields that change how the number should be read.

## `is_enabled`

When an organization switches extra usage off, its `organization` limit shows `is_enabled: false`. The stored `amount` survives and takes effect again when extra usage is switched back on. Every other limit has `is_enabled` set to `true` at all times, so the flag is informative only on the `organization` limit.

## `auto_raise`

An automatic raise is created when a member's spend-limit increase request is approved automatically. Only the per-user limit of a Claude Enterprise member can have one, and the field is `null` on a limit without a raise. Anthropic reverts the limit some time after the raise's `expires_at`, so a display should not present that timestamp as the exact moment of the revert.

## What writes do to a raise

Any write before the revert, whether through the API or in claude.ai, has one of two effects:

- **Different amount.** The raise ends for good. `auto_raise` turns `null` and the limit is not reverted. Writing the raised amount again afterward does not bring the raise back.
- **Same amount.** The raise stays in place and the limit still reverts.

An editing tool should therefore warn before changing the amount on a limit whose `auto_raise` is not `null`, since the change cancels the revert. Ending one raise does not block future ones: an automatic approval in a later period can start a new raise on the same limit.